A scheduled task in Claude Cowork can run a custom `/drift-review` skill before merge, when design drift is cheapest to catch. Ask Claude to create it or open Scheduled in the sidebar:

```text
Set up a scheduled task for weekdays at 10am and 4pm: check open PRs labeled "ui" and Design-QA/Sprint-42 for new screens, run /drift-review on each, and draft the drift report as a PR comment or a #design-system post for me to approve.
```

Using a folder on the computer requires keeping it on and awake with the Claude desktop app open.